**Q: I'm new to MCP. I thought the only way to get data from my server to Claude was to define a tool and let Claude call it. Is there another route?**

Yes, the Model Context Protocol (MCP) also has resources. A resource is data that your MCP server exposes so that your application can place it directly in the prompt it sends to a model like Claude. No tool call is needed to reach the information.

Say your server holds a set of documents. You can expose them as resources, have your application fetch the relevant one through its MCP client, and include the text in the prompt. Claude then starts with the context already in front of it, which is a more efficient way to supply that context than having it request the data through a tool.